# Annotated listing: the setup half of a streaming weather agent

Everything that precedes the loops in a TypeScript tool-use program on the Claude API fits in one short listing.

```typescript
import Anthropic from "@anthropic-ai/sdk";
import { betaZodTool } from "@anthropic-ai/sdk/helpers/beta/zod";
import { z } from "zod";

const client = new Anthropic();

const getWeather = betaZodTool({
  name: "get_weather",
  description: "Get current weather for a location",
  inputSchema: z.object({
    location: z.string().describe("City and state, e.g., San Francisco, CA"),
  }),
  run: async ({ location }) => `72°F and sunny in ${location}`,
  eager_input_streaming: true,
});

let runner = client.beta.messages.toolRunner({
  model: "claude-opus-5-6",
  max_tokens: 64000,
  tools: [getWeather],
  messages: [
    { role: "user", content: "What's the weather in Paris and London?" },
  ],
  stream: true,
});
```

**Imports.** There are three: the SDK's default export, the `betaZodTool` helper and Zod. `new Anthropic()` builds the client.

**The runner.** The tool runner, which executes Claude's tool calls and carries the conversation forward, is in the beta namespace, hence `client.beta.messages`.

**The last tool option.** `eager_input_streaming: true` is accepted inside `betaZodTool` from `@anthropic-ai/sdk` 0.136.0. On earlier releases, spread it onto the result: `{ ...betaZodTool({...}), eager_input_streaming: true }`.

**Its effect on the stream.** Arguments for `get_weather` arrive while they are being generated. Each item that the runner yields is a message stream for one iteration, and `for await (const event of messageStream)` delivers its events. Among `content_block_delta` events, `input_json_delta` holds an argument fragment in `event.delta.partial_json`, while `text_delta` holds prose in `event.delta.text`. Either can be passed to `process.stdout.write`.

**When the fragments become an input.** The SDK parses them only after the tool's content block closes. The runner then compares the result with the Zod schema and does not call `run()` if it fails.